**`nested: inherit` in a Claude Approvals organization policy**

`inherit` is one of three values for the `nested` key on a Claude Approvals organization rule, a rule kept in the config repository's `.claude/approvals.yml`. It keeps the organization's rule in force alongside a repository's own rules, so a pull request has to meet both.

```yaml
  - purpose: "A change to the review rules takes someone from security."
    paths: ["org:**/.claude/**", "org:**/REVIEW.md", "!org:sandbox/**"]
    nested: inherit
    verdict: { claude: comments, seats: [{ count: 1, from: [acme/security, "!pr/authors"] }] }
```

With this rule, a matching change needs someone from `acme/security` plus whatever the repository's rules require.